The console of a self-hosted Claude Managed Agents server is a different thing from the Claude Console at platform.claude.com, although the names are close. It is a webpage that your own server serves, and its contents are limited to what is on that server, such as the agents and sessions created there.